**Waiting up to 5 minutes for an agent's outputs in Python**

To hold off downloading until a self-hosted Claude Managed Agents server has copied a finished turn's files, fetch the newest event among tool results and sync events. Sixty checks spaced 5 seconds apart cover about 5 minutes. Compare the type as a string; `session.files_synced` is in preview and has no type in the Python SDK. With a `client` pointed at your server, the call is `client.beta.sessions.events.list`:

```python
betas = ["managed-agents-2026-04-01", "self-hosted-files-2026-12-09"]
event_types: list = ["user.tool_result", "session.files_synced"]

for _ in range(60):
    events = client.beta.sessions.events.list(
        session_id, types=event_types, order="desc", limit=1, betas=betas
    )
    if events.data and events.data[0].type == "session.files_synced":
        break
    time.sleep(5)
```